**Keeping a long job alive through an API overload**

A build or test run can be lost when an overload lasts longer than the SDK retries, because the reference Python async tool loop for the Claude Messages API stops running work when a request fails for good. If the job must continue, handle overload and connection errors yourself and resend for as long as calls are running, spacing the attempts and capping them. This amounts to your own retry loop around the SDK, something usually discouraged and accepted here for the sake of the running work.